**Reference card: settings that matter when a model gateway misbehaves**

These entries cover configuration of a self-hosted Claude Managed Agents server whose model calls go through a model gateway.

**`inference.gateway.streaming`**
Controls whether the `gateway` provider streams replies. It starts out off for two formats, `bedrock-invoke` and `vertex-raw-predict`. Having it off under the `gateway` provider is the only way that the server runs without streaming. To disable streaming yourself, set it to `false` and apply the change, but do that last: read timeouts are raised first, and the `gateway` provider must already be in use.

**`inference.model_fallback`**
An example of a setting that the `gateway` provider doesn't accept. It matters when you move from another provider to `gateway`, a move that is required before streaming can be turned off. Delete it, along with any other setting that `gateway` rejects, ahead of the switch. If one remains, the server won't start.

**`limits.model_call_timeout`**
Default: 20 minutes. On a server that doesn't stream, use this value as the target for the read timeout of the model gateway and the read timeouts of its proxies. If you have set a different value, match that value.

**`limits.stream_idle_timeout`**
Default: 5 minutes. It comes into play on a streaming server whose gateway buffers replies. Once buffering has held a reply for longer than this limit, the server retries until the turn fails, and you might be billed for each attempt. Turning off buffering in the gateway is the fix to try first.